**Who is Mend AppSec MCP meant for, and what's it supposed to achieve?**

Its Claude marketplace listing describes a range of users, from the individual developer fixing an issue to the security leader managing an application security (AppSec) program. The listing says Mend AppSec MCP puts the right Mend context into the workflow where decisions are being made. It states four aims for teams: preventing new risk, resolving existing findings faster, prioritizing what matters, and demonstrating measurable security progress. These are the listing's own claims about the product's purpose.